**Mac user. How do I get the Java language server for Claude Code's jdtls-lsp plugin?**

Install it with Homebrew. The README of the jdtls-lsp plugin, found in Anthropic's claude-plugins-official repository, gives this command for macOS:

```bash
brew install jdtls
```

The `jdtls` package is Eclipse JDT.LS, the Java language server that the plugin uses to provide code intelligence and refactoring for `.java` files in Claude Code. The plugin also requires Java 17 or later, as a JDK and not just a JRE, so check that a suitable JDK is present on the Mac as well.